Three topics make up the Claude Platform page named "Model IDs and versioning": how model IDs work, how aliases work, and how pinned snapshots work. A model ID is the string that identifies a model on a platform, such as `claude-sonnet-5-5` for Claude Sonnet 5.5 on the Claude API. The page's address is https://platform.claude.com/docs/en/about-claude/models/model-ids-and-versions, and it is the reference to read for the meaning of aliases and snapshots.